**Why Claude keeps working after a task-creation hook asks it to stop**

A hook author might output the following JSON while a task is being created, expecting Claude to halt:

```json
{"continue": false}
```

Claude does not halt. For the event that fires during a `TaskCreate` tool call, Claude Code ignores that setting, so Claude's work proceeds. This is the defined behavior of the `TaskCreated` hook event, whose supported controls for refusing a task are a `block` decision with a `reason` and exit code 2.